**Q: My understanding is that a Linear webhook is verified with an HMAC of the raw body, keyed with the secret I set on the webhook. Do I have that right?**

You do. According to the `linear-api` skill's reference in Anthropic's claude-tag-plugins repository, each Linear webhook delivery carries a `Linear-Signature` header, and its value is the hex HMAC-SHA256 of the raw request body computed with the webhook's `secret`. That `secret` is one of the fields in the `webhookCreate` input.

To verify a delivery, compute HMAC-SHA256 over the raw body using your `secret`, encode the result as hex, and compare it with the `Linear-Signature` header. The input is the raw body as received, so run the calculation on it rather than on JSON that you have parsed and serialized again.